An application that parses Claude's reply after a sandboxed calculation should expect more than text. With the code execution tool in the Messages API, each command Claude ran is recorded in a block of type `server_tool_use`, interleaved with the tool result block that reports its outcome. Claude's written answer comes after those pairs. The identifier of the sandbox is kept at the response's top level, in the `id` field of the `container` object, and a later request can reuse it.